An online shop now receives payments started by shopping agents rather than by people clicking a button. Its risk developer, Omar, wants to confirm that a customer really approved a payment before asking whether it looks suspicious, and he has no wish to study a signing protocol.

The Claude Cookbook's fraud-review agent on Claude Managed Agents follows a verify-then-reason order. Because it reviews agent-initiated payments, it checks an AP2 (Agent Payments Protocol) mandate, the signed credential proving that a user authorized the payment, before any behavioral analysis. The agent calls the `verify_mandates` custom tool and acts on its verdict: valid, constraints-satisfied, and double-spend. The ES256 JWT signing and verification stay encapsulated in the Python module `ap2_mandates.py`, so Omar can follow the example without learning the protocol. The signed mandates and receipts are stored in MongoDB alongside the transactions.